**What's missing from my `Sdk::builder()` chain?**

*I set up OpenTelemetry by hand for the Anthropic PHP SDK with `Sdk::builder()->setTracerProvider($tracerProvider)->buildAndRegisterGlobal();`. I figured defaults cover the rest. Anything I overlooked?*

Yes, the propagator. A propagator is the piece of OpenTelemetry that carries trace context in request headers, and defaults don't supply one here: when OpenTelemetry for PHP is built in code, it registers no propagator. Add one to the chain yourself:

```php
use OpenTelemetry\API\Trace\Propagation\TraceContextPropagator;
use OpenTelemetry\SDK\Sdk;

Sdk::builder()
    ->setTracerProvider($tracerProvider)
    ->setPropagator(TraceContextPropagator::getInstance())
    ->buildAndRegisterGlobal();
```

`TraceContextPropagator::getInstance()` returns the propagator, and `setPropagator` puts it in the configuration that `buildAndRegisterGlobal()` registers. Setting a tracer provider does not do this for you. After this block, create the client with `new Client()` and make your Claude API calls.